**Retrieve and list requests during a workflow run**

Retrieve and list requests for a session, for its threads and for their events all count toward the read limit for Claude Managed Agents endpoints (beta). Repeating them to check on a workflow run, the background execution of an agent-written program, spends that allowance. The recommended way to follow a run is the session's event stream, in place of polling.